The Migration Guide page in the Claude Platform documentation is a list of per-model migration guides. It is found at `https://platform.claude.com/docs/en/about-claude/models/migration-guide.md`. Using it takes two steps: read the list to locate the guide written for the Claude model being migrated to, then fetch that guide as the next request.